# How Zoom's Granular OAuth Scopes Are Named

The Zoom plugin is a partner-built Claude plugin in Anthropic's knowledge-work-plugins GitHub repository. Its oauth skill contains a reference file, `skills/oauth/references/granular-scopes.md`, that maps each Zoom API endpoint to its granular scopes, the OAuth scope strings listed for that endpoint. The file credits Zoom's developer documentation at developers.zoom.us/docs/integrations/oauth-scopes-granular as its origin.

In the Zoom Meeting tables, a scope name is a series of parts separated by colons. A prefix comes first, then an action (`read`, `write`, `update` or `delete`), then a resource. An `:admin` or `:master` suffix may follow. The endpoint that creates a meeting shows all three forms:

```
meeting:write:meeting
meeting:write:meeting:admin
meeting:write:meeting:master
```

Five other core meeting operations follow the same pattern, and each is listed unsuffixed, with `:admin` and with `:master`. Getting a meeting is `meeting:read:meeting`, updating one is `meeting:update:meeting`, and deleting one is `meeting:delete:meeting`. Listing meetings changes the resource part, giving `meeting:read:list_meetings`. Updating meeting status is `meeting:update:status`.

Some endpoints offer fewer forms. The H.323/SIP device endpoints use the `h323_device` prefix and appear only with the `:admin` suffix. Creating such a device lists `h323_device:write:device:admin`, updating one lists `h323_device:update:device:admin`, deleting one lists `h323_device:delete:device:admin`, and listing all of them uses `h323_device:read:list_devices:admin`. The four action words are the same ones used for meetings, but these device endpoints have neither an unsuffixed scope nor a `:master` scope.